`Claude <noreply@anthropic.com>` is the identity on the commits that PR Steward pushes. PR Steward is the Claude Code agent that works on GitHub pull requests you open, and when it pushes a fix, the fix is an ordinary commit on your pull request's branch. Both the author field and the committer field of that commit hold `Claude <noreply@anthropic.com>`.